"Whose information would I actually be looking at?" A corporate development analyst at a logistics firm asked this before recommending a research add-on to her manager. She scouts young businesses as possible acquisitions and needs to know where the underlying records come from and how wide they reach.

For Harmonic, a listing in the Claude marketplace on claude.com, the answer is the vendor's own records. Harmonic lets users search, enrich and research startups and companies using Harmonic's proprietary data. According to the listing, that data covers millions of companies and the people behind them. The scale figure is Harmonic's own description, so the analyst wrote it in her memo as the listing's claim. She also noted that the coverage includes people as well as companies, which matters when she needs to know who runs a target.